**Q: When Claude Code calls the advisor model, does the advisor only get a short summary of the problem? I assumed it wouldn't see the tool output.**

It sees more than a summary. The advisor, the second and typically stronger model that Claude can consult during a Claude Code task, receives the full conversation. That includes every tool call Claude has made and every result that came back.

What the advisor returns is guidance. Claude applies that guidance and then continues the task. For example, if Claude consults the advisor while stuck on a recurring error, the earlier tool calls and their results are part of what the advisor reads. The advisor tool is deprecated and turns off in January 2027.